During a live demo of a warehouse voice-picking app, a Claude key flashed on the projector. The on-call developer wants to switch it off at once from a script and label it so that teammates understand why.

One Admin API call covers both steps. In Anthropic's Python SDK, `client.organization.api_keys.update` renames or deactivates an API key. It takes the key's ID, which starts with `apikey_`, along with `status="inactive"` to deactivate and `name` to rename:

```python
client = anthropic.Anthropic()

api_key = client.organization.api_keys.update(
    "apikey_01Rj2N8SVvo6BePZj99NhmiT", status="inactive", name="Shown at demo"
)

print(f"id: {api_key.id}")
print(f"name: {api_key.name}")
print(f"status: {api_key.status}")
```

The response is the key with its `id`, `name` and `status`, so the developer can confirm that it now reads `inactive`. The default client takes an Admin API key from `ANTHROPIC_API_KEY` or an access token from `ANTHROPIC_AUTH_TOKEN`, and `client.organization.api_keys.list` supplies the ID.